Nurses' shift planners at a staffing agency ask Claude in claude.ai about open shifts, and the answers come from a scheduling server that was hooked up during Anthropic's early trial. The developer who inherited the setup worries that it will stop at any moment and wants to know what to look at before moving it forward.

That hookup is a research preview MCP tunnel in Claude Enterprise, and it keeps working. Before following the migration path for it, the developer checks four points:

1. **Access:** whether the organization has access to MCP tunnels, since preview access doesn't carry over.
2. **Tunnels API key:** whether the install used one, so an Owner can revoke it.
3. **IP allowlist:** whether an install that uses a connect token has an entry.
4. **Beta token:** whether one exists, because on release 3.0.0 or later it shouldn't be rotated for an upgrade.